**`BetaManagedAgentsBedrockSessionListItem`**

`BetaManagedAgentsBedrockSessionListItem` is a Managed Agents `session` on Amazon Bedrock as the list of sessions returns it in the beta Claude Managed Agents API. It is a reduced form. Of a session's resources, it shows only the memory stores, each given as its type tag and two IDs. Other fields, such as `metadata`, `stats`, the full `agent` and every resource in full, are read by retrieving the session by its `id`.

```
GET /anthropic/v1/sessions/{session_id}
```